Before a database or tech stack is picked, the MongoDB Atlas (Managed MCP) plugin in the Claude marketplace has a skill intended for use. That moment includes the start of a new app or service, and it also includes the point at which an existing one gains storage. The skill for this stage is described as the official one for MongoDB and Atlas, and its name is `mongodb`.